Omar adapted a research agent so that it keeps notes between runs. Yesterday's run saved a file, yet today's run finds nothing and starts over. His script builds a new storage object at the top of every run.

The Claude API's memory tool (`memory_20250818`) is client-side, so notes live wherever Omar's backend puts them. In the Claude Cookbook context engineering notebook (March 20, 2026), the Python class `MemoryToolHandler` creates a new temporary directory when called without `base_dir`, which gives the agent an empty `/memories`. The notebook uses that deliberately for its no-memory baseline and reuses the first handler to carry notes forward:

```python
empty_memory = MemoryToolHandler()  # fresh, empty /memories

memory_s2 = run_research_session(
    S2_TASK,
    memory_handler=memory,  # SAME handler as Session 1
    max_turns=12,
    label="memory/s2-with",
)
```

`run_research_session` is the notebook's helper and `S2_TASK` is the follow-up prompt. Omar's follow-up session must receive the earlier session's storage backend.